**Why MCP standardized tool names: SEP-986**

For a time, the Model Context Protocol (MCP) prescribed no format for the names of tools. Each implementation chose its own separators, casing and character set. That variety could confuse implementers and users, cause errors when a tool was invoked, and make documentation and automation harder.

SEP-986, titled "Specify Format for Tool Names", was the response. It is a Standards Track proposal that kentcdodds created on 2025-07-16, and it reached Final status. It set four aims:

1. Tool names are predictable and interoperable across clients.
2. Names can be hierarchical or namespaced, for example with `/` and `.`.
3. Names written for people and names generated by machines are both supported.
4. No needless restriction blocks a valid use case.

The last aim explains why the proposal did not mandate lower-kebab-case, the style of lowercase words joined by dashes. That convention is common, but community discussion showed that many tools and clients use uppercase letters, underscores, dots and slashes for namespacing or clarity. The accepted character set was based on patterns used in major clients such as VS Code and Claude, and it aligns with common conventions in programming and APIs. On security, the proposal concluded that a standard name format introduces no new risks.

SEP-986 is preserved as a historical record of the design as it was accepted. Changes made to the protocol after finalization do not appear in it. Anyone building an MCP implementation takes the authoritative tool name requirements from the current MCP specification and its changelog.